A paraplanner assembling meeting materials sees that a client's trust agreement has been flagged for missing pages. He isn't a lawyer and isn't sure how firmly the brief should word the problem.

Wealth.com records estate insights per document, covering problems that keep a document from doing its job, such as not executed, unsigned or missing pages. The estate-and-tax-brief skill in Anthropic's Claude for Financial Advisors plugin pulls these in Step 2 and tells Claude how to frame them. They are presented as observations to discuss, not as findings or as a legal review. Claude also notes that they can change as documents are re-examined. In the paraplanner's case, the missing pages would appear in the brief as something for the advisor to raise in the meeting, with that caveat attached.